A proactive loop in Claude Code, one started by an event or schedule with no human in real time, can be composed from several features. In its June 30, 2026 article, the Claude Code team described one for incoming feedback with four pieces: `/schedule` (then a research preview) to run a routine that checks for new reports; `/goal` to define done, with skills documenting how to verify it; dynamic workflows (also a research preview) to orchestrate agents that triage each report, fix it and review the fix; and auto mode so the routine runs without stopping to ask for permission.